# The parameters of the tool runner

The tool runner in the Anthropic TypeScript SDK is a beta helper that carries a conversation with Claude through repeated tool executions. It is created with `anthropic.beta.messages.toolRunner(params)`, whose return value is a `BetaToolRunner`.

Most of `params` is an ordinary message request. Every standard message parameter is allowed with a single exception, `compaction`, which cannot be set because each request in the loop would compact again. With the `compact-2026-09-04` beta, `runner.compactBeforeNextTurn()` schedules a compaction instead.

Three parameters are added on top:

- `tools: Array<BetaToolUnion | BetaRunnableTool>` is the array of tools.
- `max_iterations?: number` caps the number of tool execution iterations. Leaving it out means that there is no limit.
- `thread?: false` controls how history travels. By default the runner keeps the conversation in a message thread. Passing `false` sends the whole history with every request.

```ts
const runner = anthropic.beta.messages.toolRunner({
  model: 'claude-sonnet-5-6',
  max_tokens: 1000,
  max_iterations: 10,
  thread: false,
  messages: [{ role: 'user', content: 'Find every page that mentions rate limits.' }],
  tools: [searchDocsTool],
});
```

In this snippet `searchDocsTool` stands for a runnable tool defined earlier.

Parameters can be revised after creation through `setMessagesParams()`, which takes either a new set of parameters or a mutator function that receives the previous ones. The direct form usually spreads `runner.params` and overrides a few values:

```ts
runner.setMessagesParams({
  ...runner.params,
  model: 'claude-haiku-5-5',
  max_tokens: 500,
});
```

The `thread` setting chosen at creation determines what may be revised. `system` and `tools` are fixed for the length of a run unless the runner was created with `thread: false`, as the one above was.